**Which program printed the error?**

Some messages about an exited process, a slow start, or an ended connection come from the launching program, not from Claude Code. A slow start reads `Claude Code didn’t finish starting in time` or `Subprocess initialization did not complete within 60000ms`. An exit reads `Claude Code process exited with code N`. A connection that ends mid-message reads `The connection to Claude Code ended before this message completed`. All four belong to the group called wrapper and IDE errors.